**`ANTHROPIC_BASE_URL` in Claude Desktop**

`ANTHROPIC_BASE_URL` is one of the environment variables that Claude Desktop sets itself. In the Code tab, a local session (one running on your own machine) gets Anthropic's API host as the value when you're signed in with a Claude account. Setting the variable yourself is therefore not how you point such a session at a gateway. For that, set up Desktop's third-party inference configuration.